**Q: How much control do I keep over autonomous agents in Cosmos by Harness?**

The customer makes three decisions, which the product's Claude Marketplace listing groups under "Human in the loop". You decide what agents may change, you decide which checks must pass, and you decide where a person approves. Cosmos by Harness is described as a software factory whose agents work autonomously from ticket to production, and these three choices are how people stay involved: the scope of changes, the required checks and the approval points are set by you.